A general counsel is due on a call in an hour and wants one view of every matter where employees have been told to keep their documents. She doesn't want to open each file.

Those instructions are legal holds, and the litigation-legal plugin in Anthropic's claude-for-legal GitHub repository reports on all of them at once. She runs the status mode with no matter slug, the short identifier that names a single matter:

```
/legal-hold --status
```

The slug is left off because the report covers the whole portfolio. The skill reads `_log.yaml`, the matter log where each row carries its `legal_hold` fields, and produces a portfolio-wide hold status report. There is a second route to the same report: `/portfolio-status` can invoke it as a section of the portfolio rollup.